The desktop engineering team at an insurance broker has asked Tom, the company's Salesforce admin, to "do the Salesforce side" so that brokers can use Claude Desktop with CRM records. He needs to know what that involves.

Tom registers Claude Desktop as an agent in Salesforce's Headless Toolkit App, following Salesforce's [Set Up Your Org](https://developer.salesforce.com/docs/platform/hosted-mcp-servers/guide/setup-overview.html) guide. The type of agent matters: he registers one that runs on each user's local machine, not on a provider's server. The **Redirect URL** field takes this value:

```
http://localhost:53280/callback
```

He also activates the **Salesforce** MCP server in the org, using Salesforce's [Activate MCP Servers](https://developer.salesforce.com/docs/platform/hosted-mcp-servers/guide/activate-mcp-servers.html) guide. If the org is a production org, Salesforce requires usage-based billing before this work; a sandbox doesn't. The agent's **Consumer Key** is what he then passes to the desktop team.